Family biographies in a genealogy app sometimes break off before the last generation. The developer's habit is to label every such case "too long" in the logs, which hides the fact that two separate limits can cut a reply short.

The Claude Messages API distinguishes them in the response's `stop_reason` field, which states why Claude stopped generating. A value of `max_tokens` means the output reached the `max_tokens` limit set in the request. The app fixes that by raising `max_tokens` or by continuing the response. A value of `model_context_window_exceeded` means the response filled the model's context window, and the app should treat the biography as truncated.

One exception covers both values. If the request enables Resumable Messages, a beta feature that lets one turn span several requests, the app follows the Resumable Messages steps instead of the handling above.